A help desk analyst at a university supports staff who use the Claude Office add-in against Foundry with no shared secret. A new hire asks her what actually decides whether he is let in, and she wants an accurate answer.

In keyless Foundry mode, configured with `gateway_auth_source=entra` and `azure_resource_name` through the `claude-for-msft-365-install` plugin, the add-in obtains an access token whose audience is `cognitiveservices.azure.com`. That token travels as `Authorization: Bearer` on every Foundry call, and the add-in acquires a new one before it expires. On the receiving side, Azure validates the token and then checks whether the user holds the **Cognitive Services User** role on the Foundry resource. No key is stored anywhere in this arrangement. For the new hire, the answer is that he needs that role on the resource.